A mock-interview coach built on the Claude Messages API has a benchmark harness that warms the prompt cache once, then runs every model and effort combination expecting to reuse it. Within long sessions it also flips the top-level effort between turns. The cost numbers for the effort comparison jump around.

Cells in a model × effort grid cannot be counted on to share a cache. The prompt cache is per-model, and on the Messages API the top-level effort setting shapes the rendered prompt. Changing top-level effort mid-conversation can invalidate all or part of the cache, and that invalidation noise lands in the effort arm's costs.

The harness should keep effort fixed within any session whose cost is being measured, giving each effort level separate sessions. It should also warm each cell individually, or label the readings as cold.